A platform engineer for a code review bot keeps all configuration in scripts and doesn't want a manual step for pointing a Claude workspace at the company's activated Google Cloud Storage bucket.

The Admin API attaches the bucket for customer-owned storage in Enterprise Frontier Safeguards (EFS, beta). Update the workspace with `POST /v1/organizations/workspaces/{workspace_id}`, setting `inference_data_privacy.safeguards_storage` to type `external` with the `id` of the External Storage, Anthropic's record of the bucket. The Claude Console calls this field **Sealed Safety Data storage**. With the Python SDK:

```python
client = anthropic.Anthropic()

workspace = client.beta.organization.workspaces.update(
    "wrkspc_01AbCdEfGhJkLmNpQrStUvWx",
    inference_data_privacy={
        "safeguards_storage": {
            "type": "external",
            "external_storage_id": "estrg_01SDCCSbTxrXDpWc1phhtcfK",
        },
        "human_review": {"type": "disabled"},
    },
    betas=["efs-2026-10-01"],
)
```

After a successful attach, the bucket's status becomes `active`. The `human_review` entry is there because attaching alone leaves Anthropic Human Review on.